Sanjay's team keeps shared helper agents in a separate folder outside the main project, and his Python Claude Agent SDK app pulls that folder in with `add_dirs`. The helpers work. Then he edits one while a session is running, and the agent keeps following its old instructions.

Added directories are loaded but not watched. Claude Code loads `.claude/agents/`, where subagents are defined as markdown files, from any directory added with the Agent SDK's `add_dirs` (Python) or `additionalDirectories` (TypeScript) option, or with the CLI's `--add-dir` or `/add-dir`. It doesn't monitor those locations for changes, so a new or edited agent file there needs a session restart.

Sanjay restarts the session to load his edit. The automatic pickup within a few seconds that he remembered belongs to the watched directories, `~/.claude/agents/` and `.claude/agents/`.